**Q: We only plan to use Enterprise Frontier Safeguards in two workspaces. Will accepting the terms touch anything beyond those two?**

It will. Accepting the terms for Enterprise Frontier Safeguards (EFS, in beta) turns on the Compliance API, which then starts recording activity, and this happens for the organization, whichever workspaces you intend for EFS. The reach extends further: every other eligible organization linked to your Verification Portal profile (portal.anthropic.com) gets the Compliance API turned on too.

Later links count as well, since an organization that you link to the profile after accepting can get the Compliance API. Review your linked organizations beforehand, because in a Claude Console organization that has EFS you can't switch the Compliance API off yourself.